**Paths that worked on a laptop point nowhere in the cluster**

A bike-share operator is moving its fleet rebalancing agent to a self-hosted Claude Managed Agents server on Kubernetes. The server uses the `oauth_exchange` credential supplier to obtain short-lived model gateway tokens, and it authenticates to the operator's assertion callback with a client certificate. The settings still name files under `/etc/callback/`, which the server pods don't have.

The server chart delivers such files from a Kubernetes Secret. Put the certificate files and any client secret in a Secret, then name it in `server.extensionFiles.secretName`:

```yaml
server:
  extensionFiles:
    secretName: callback-files
```

Next, point `cert_file`, `key_file`, and `secret_file` at their paths under `/run/cma-server/extension-files/`:

```yaml
auth: { type: mtls, cert_file: /run/cma-server/extension-files/client.pem, key_file: /run/cma-server/extension-files/client.key }
```

The Secret name and the file names above are examples, so substitute your own.